Automation can build a project status page and update it, yet it cannot publish the page. The reason is that headless Claude Code runs, those launched with `claude -p`, come without the Artifact tool that does the publishing. Anyone using Anthropic's project-artifact plugin therefore needs an interactive session for the publish step.